A lab head reads two drafts from a rotation student. One asks how cells communicate, which is too broad to attack. The other asks about a single residue in a single protein, and nobody outside the lab would care. She needs a standard to hand the student. Skill 8 (Integration and Synthesis) of the scientific-problem-selection skill, part of the Bio-Research plugin in anthropics/knowledge-work-plugins, offers one. It says a good problem statement is clear and balances two demands. It must be general enough to be interesting, which means it connects to a broad principle. It must also be specific enough to be distinctive and tractable. The student can revise by testing each draft against both halves: the first draft needs narrowing until it is tractable, and the second needs a link to a broader principle.